**Q: I've got raw audio and video pouring into my Zoom bot and honestly no idea what people usually do with it next. What are the normal destinations?**

The Meeting SDK Bot (Linux) guide in the partner-built Zoom plugin (anthropics/knowledge-work-plugins repository) names three typical outputs for a bot's raw meeting media:

- Audio arrives as PCM data and goes to a WAV/FLAC encoder or to a streaming transcription pipeline.
- Video arrives as YUV420 frames and goes to an FFmpeg transcode to MP4 or to a frame-by-frame computer-vision (CV) pipeline.
- A mixed bot pipeline captures the raw data first and post-processes it after the bot leaves the meeting.

Building one of these falls to the developer, because the Meeting SDK's `StartRawRecording()` call does not create a file.